Each product gets 8-12 points and each region gets 6-8 points when Claude explains a forecast under Anthropic's initiating-coverage skill. Margin, opex, capex and working capital assumptions are required as well. These rules govern the report's Projection Assumptions, which Task 5 of the skill flags as critical and describes as the part that "separates amateur from professional analysis." The skill is found in the anthropics/financial-services repository's equity-research plugin.